Finding the token size of a JPEG before sending it to Claude takes two steps in Python. First turn the image bytes into a base64 string, then wrap that string in an `image` block inside the user message given to the SDK's token counting method, `client.messages.count_tokens`:

```python
import base64

with open("/path/to/image.jpg", "rb") as image_file:
    image_data = base64.standard_b64encode(image_file.read()).decode("utf-8")

image_block = {
    "type": "image",
    "source": {"type": "base64", "media_type": "image/jpeg", "data": image_data},
}

client = anthropic.Anthropic()

response = client.messages.count_tokens(
    model="claude-opus-5-6",
    messages=[
        {
            "role": "user",
            "content": [image_block, {"type": "text", "text": "Describe this image"}],
        }
    ],
)
print(response.json())
```

Encoding is required because this Claude API endpoint rejects `url` and `file` image sources.